**Which shell runs a Claude Code skill's injected commands**

Commands that a skill marks with `` !`command` `` or places in a ` ```! ` block use `bash` by default. On a Windows machine that lacks Git Bash, they default to `powershell`. To make the choice explicit, set the `shell` field in the frontmatter of `SKILL.md` to one of those two values. Choosing `powershell` carries a condition: the commands go through PowerShell when the PowerShell tool is enabled.

```yaml
---
description: What this skill does
shell: bash
---
```